**Self-test: interpreting Plugins API responses**

These questions assume a Claude Enterprise organization and an Enterprise Admin API key with the `read:plugins` scope.

**1. An organization marketplace shows `default_installation_preference` as `not_available`. Did someone choose that?**
Possibly not. The field reads `not_available` when no default was ever set. Its value is the organization-wide one for every plugin in the marketplace that has no setting of its own.

**2. Another marketplace shows `null` in that field. What kind is it?**
A member's personal marketplace.

**3. A marketplace created months ago has `source` `manual` and `sync_status` `null`. Is a synchronization overdue?**
No. Synchronization is never attempted for `manual` marketplaces, so `null` is permanent. Expect `last_sync_ended_at` and `last_sync_read_sha` to be `null` as well, as they are for any marketplace that is not synchronized.

**4. What does `GET /v1/organizations/plugin_marketplaces/engineering-tools` return?**
`400`. The path needs a marketplace ID beginning with `marketplace_`, and a name lacks that prefix.

**5. A correctly prefixed ID was copied from a different organization. What status comes back?**
`404`, the same status as for a prefixed ID that matches nothing.

**6. A request for a member-owned plugin's shares (the grants its owner made) returns an empty `data` array and a non-null `next_page`. Is the plugin unshared?**
That cannot be concluded yet. `plugin_share` objects may appear on later pages, and an empty page is the full list only when `next_page` is `null`. In the Python SDK, iterating over `client.organization.plugins.shares.list(plugin_id)` requests further pages for you.